Carla, a DevOps engineer at a logistics company, is asked to let developers call on Claude from GitHub comments. Her company reaches Claude models through Amazon Bedrock. A coworker tells her that a single command did the whole job on his personal project.

The coworker used `/install-github-app`, the Claude Code command for quick setup of the Claude Code GitHub Action. Quick setup works with the Claude API and with Claude subscriptions, which is why it suited his project. Carla's company uses a cloud provider, so she follows a separate setup, described under "Use Claude Code GitHub Actions with cloud providers" in the Claude Code documentation. The same route applies to teams on Google Cloud's Agent Platform or Microsoft Foundry. How the organization accesses Claude decides which path to take.